# Troubleshooting: A Skill Version Lookup Fails on Microsoft Foundry

**Symptom.** A call to Get Skill Version, the beta Skills API method that returns one version of a skill, does not come back with a 200 response when sent through Microsoft Foundry.

**Check the request shape first.** On Foundry the host is built from your Foundry resource name, the route begins with `/anthropic`, and the key is sent in a header called `api-key`. Compare your call with this form:

```bash
curl https://$ANTHROPIC_FOUNDRY_RESOURCE.services.ai.azure.com/anthropic/v1/skills/$SKILL_ID/versions/$VERSION \
    -H 'anthropic-version: 2026-10-21' \
    -H "api-key: $ANTHROPIC_FOUNDRY_API_KEY"
```

Confirm that the `/anthropic` prefix sits between the host and `/v1/skills`.

**Check the value of `$VERSION` next.** The last path segment is a string with two ordinary forms: a version ID, or the literal `latest` for the newest version of the skill. The rule changes when the request carries the `skills-2025-10-02` beta header. In that case versions are addressed by Unix epoch timestamp, such as "1759178010641129". Make sure the kind of value you send matches whether that beta header is present.

**Read the error code if the status is 400.** Get Skill Version has two specific error codes, and both arrive with HTTP status 400:

- `claude_code_key_creator_not_member`
- `organization_on_hold`

Because they share a status, the status line cannot tell you which one occurred. The code is the value of `error.details.error_code` in the response body.

**Allow for other failures.** Those two codes are not the complete set of possible errors. Like any method, this endpoint can also return the general HTTP errors.